**Q: I've seen plenty of reports end with vague advice. What does the performance-report skill in Anthropic's Marketing plugin require for each recommendation?**

Every recommendation has five parts under this skill from the knowledge-work-plugins GitHub repository. It says what to do, then why, and the reason has to be linked to a specific insight from the data. It rates expected impact as high, medium or low, and rates the effort to implement on the same three-level scale. Finally it assigns a priority of immediate, next sprint or next quarter. The skill also has the recommendations prioritized in a 2x2 matrix of impact against effort.